# Code review: a Python handler for CMEK webhook events

This Python function handles parsed events from organization webhooks, a beta feature of the Claude API. It tracks customer-managed encryption keys (CMEK), which the Admin API calls external keys.

```python
failed_keys = set()

def handle(event):
    data = event["data"]
    if data["type"] == "external_key.failed":
        assert data["id"] not in failed_keys
        failed_keys.add(data["id"])
    elif data["type"] == "external_key.recovered":
        failed_keys.remove(data["id"])
```

**Comment 1: the events don't always alternate.** Either one can be missed. Two `external_key.failed` events in a row trip the assertion, and an `external_key.recovered` with no earlier failure makes `remove` raise `KeyError`. Both sequences can occur, so drop the assertion and use `discard`.

**Comment 2: nothing checks the key's actual state.** After the endpoint returns `2xx` for either event, call `POST /v1/organizations/external_keys/{external_key_id}/validate` with `data["id"]`, authenticated by an Admin API key or an `org:admin` token. A `failure` whose `error` message says to try again means doing what it says and revalidating, and other `failure` messages go to CMEK troubleshooting.

**Comment 3: key-level state hides workspace-level refusals.** `data` holds `type`, `id` (the `ekey_` key ID), and `organization_id`. It names no workspace, since one key can serve several. Even `success` from validation covers at most one workspace, and your key management service might refuse the rest, for instance under an AWS key policy that lists workspaces. Each workspace that uses the key needs its own check.

**Comment 4: an entry can stay forever.** Only `external_key.recovered` clears the set, and that event might not arrive. Clear the entry when validation and the workspace checks, repeated after a fix, pass.